A research-summary tool escalates hard questions to a stronger Claude model mid-conversation. The developer assumes the stronger model will inherit all earlier reasoning and accept the same request settings.

Both assumptions need checking under preserved thinking, the Claude API feature that determines which returned thinking blocks a model can use.

First, she should look up the pair of models, because a model reads only some other models' blocks, and even a move to a more capable model can drop the reasoning. Claude Opus 5.5 reads Claude Sonnet 5.5's blocks, for example, but not Claude Sonnet 5.6's. An unreadable block is dropped unbilled and causes no error.

Second, she should review the thinking setting in her request. A thinking type that the new model doesn't accept causes a 400 error, so this mistake fails the call while an unreadable block does not.